**Which Claude model sits at the center of Sett's playable-ad system?**

Opus 4.5. Anthropic's case study on Sett described it as the core model at the heart of Sett's architecture. Its job there was the planning and the creative coding that produce playable ads, which are interactive mini-games used to acquire users for mobile games. The case study also noted that Claude's role went beyond generating content, since it functioned as the orchestrator agent managing the whole production workflow. Sett, a Tel Aviv company, used this setup on the Claude Platform with AWS as partner.